**Q: I'm writing a runbook for whoever administers our Linked billing app. Which Console actions deserve a "no way back" label?**

Put the label on these two for a Linked billing app (beta on Claude Platform).

The first is archiving the app's default workspace, the workspace in your organization where requests with customers' own access tokens run. Archiving revokes every OAuth token that runs in it and can't be undone, so don't archive it once a customer is linked.

The second applies only if the app's **Permissions** tab in the Claude Console lists the deprecated scope `org:billing_attribution`. Removing that scope is also permanent.